# Troubleshooting: users are notified twice for one Managed Agents event

**Symptom.** Your endpoint for Claude Platform's Managed Agents webhooks sends the same alert more than once, although the session went idle only once.

**Likely cause.** Anthropic retried the delivery, and the handler treated the repeat as new. An event is the state change being reported, while a delivery is one attempt to POST it, so one event can arrive in several deliveries.

**Check the response code.** A delivery is acknowledged when the endpoint returns a 2xx status. No particular code in that range is required, so confirm that every successful path, including the one that skips a duplicate, ends in one.

**Check the dedupe key.** A key built from the `webhook-timestamp` header is the wrong choice, because that header is the clock for the individual attempt. The envelope's `created_at` field is different: it records when the event occurred, for example `2026-03-18T14:05:22Z`, not when the POST was sent.

**Fix.** Deduplicate on the top-level `id` of the payload, a value such as `whe_9d5c1f7e...`. It belongs to the event, and each retry repeats it without change. In a Python Flask handler, where `event` is the result of the SDK's `client.beta.webhooks.unwrap()` and `seen_event_ids` is your own set of processed IDs:

```python
if event.id in seen_event_ids:
    return "", 204
seen_event_ids.add(event.id)
```

**Confirming from logs.** The `webhook-id` request header carries the same value as that top-level `id`. If your logs record headers, two requests with a matching `webhook-id` are two attempts at a single event.